Forgetting to name a block sends a resource to the default, unaliased block of Anthropic's Terraform provider. On the Claude API, suppose you signed in with `ant auth login --profile admin --scope org:admin` and declared a block with `alias = "admin"`, `organization_id = var.organization_id` and `profile = "admin"`. A workspace resource, like any other organization resource or data source, reaches that access only by naming the alias in `provider`:

```hcl
resource "anthropic_workspace" "research" {
  provider = anthropic.admin
  name     = "research"
}
```